**Our AWS admin just relaxed the policy that was blocking Anthropic. What do I click to confirm the EFS bucket works now?**

That depends on whether the **Connect storage** dialog is still open in the Claude Console. If it is, click **Test again**. If you closed it, find **Storage destinations**, click **Finish setup**, and then click **Test setup**. Either path reruns the test of your Amazon S3 bucket for Enterprise Frontier Safeguards (EFS, in beta) customer-owned storage. **Finish setup** keeps the AWS account and bucket name you entered earlier, so you're testing the same setup that your admin's policy change affects. When the test still fails after the fix, tell your Anthropic account team.